CLAUDE.md, the file that holds a Claude Design project's rules, moves with the project from the standalone version (claude.ai/design) to Claude. Claude doesn't follow it automatically there, so tell Claude the rules in the chat or ask it to read the file. When the project has several pages, name the page you want changed. If pages share a style or script file, a change to that file shows on all of them.